**Download Transcript in the Claude pane**

Download Transcript saves your Claude for M365 chat as a file. In the Claude pane, select More options, then Download Transcript. Use it when something goes wrong or when Office often stops responding during requests. Send the file to your IT admin through your usual support channel, together with the time of the problem. Keep in mind that the file contains your chat.